**Claude only used web search. What do I send back?**

*I'm used to answering every tool call with a `tool_result`. This Claude API response has only `server_tool_use` blocks. What result do I construct?*

None. The habit applies to client tools, which your code executes. Server tools such as web search and web fetch are run by the API, so a turn made up solely of those calls normally already includes its result blocks, for example `web_search_tool_result`. The case needing action is a turn that comes back suspended, such as one with `stop_reason` `pause_turn`. Re-send that assistant content as-is, with the same tools, and still without a `tool_result`. If the request enables Resumable Messages (beta), continue a `pause_turn` response with its resumption token.